**Evidence first, question second: laying out a cited RAG prompt in Go**

A RAG (retrieval-augmented generation) prompt for the Claude API has two ingredients: the text your retriever found and the thing the user asked. They do not need separate messages. With the Anthropic Go SDK, build the retrieved passage as a `search_result` block, follow it with `anthropic.NewTextBlock("How do I authenticate?")`, and hand both to the same `anthropic.NewUserMessage` call.

```go
passage := anthropic.ContentBlockParamUnion{OfSearchResult: &anthropic.SearchResultBlockParam{
    Source:    "https://docs.example.com/auth",
    Title:     "Authentication",
    Content:   []anthropic.TextBlockParam{{Text: "Send the API key in the Authorization header."}},
    Citations: anthropic.CitationsConfigParam{Enabled: anthropic.Bool(true)},
}}
question := anthropic.NewTextBlock("How do I authenticate?")

response, err := client.Messages.New(context.Background(), anthropic.MessageNewParams{
    Model:     "claude-opus-5-6",
    MaxTokens: 16000,
    Messages:  []anthropic.MessageParam{anthropic.NewUserMessage(passage, question)},
})
```